A working folder in Claude Cowork is one folder on your machine that Claude reads from and writes to. For an offer package, drag in the candidate summary, offer letter template, comp approval, and benefits one-pager, then give Claude access to the folder in the Claude desktop app. Because Claude reads those files, the offer and deck quote your real terms. The filled offer, the email draft, and the HTML deck are written back to the same folder.